A hotel lobby kiosk reads Claude's answers aloud, and its Python code takes the first item of the response content and assumes it is speech. That assumption is unsafe now that long guest sessions use threshold compaction, the beta Claude Messages API feature (header `compact-2026-01-12`, edit type `compact_20260112`) that summarizes older context at a token trigger. A response can then contain a `compaction` block holding the summary, which is not the reply.

Pick the block by its type instead of its position:

```python
reply = next((block.text for block in response.content if block.type == "text"), "")
```

The expression yields the text of the first `text` block. If the response has none, it yields an empty string rather than raising an error, so the kiosk can check for that case before speaking. The full `response.content` list still belongs in the stored history, so the `compaction` block is passed back.